A meeting-notes product runs Claude Opus 5 on the Claude API and lowers the model's workload once the main summary is written. After a move to Amazon Bedrock, those requests fail with a 400 error, `Extra inputs are not permitted`.

The product relies on per-message effort, a Messages API beta (`mid-conversation-output-config-2026-07-01`) in which a `system` message with empty `content` carries a new `output_config.effort` level. Support depends on the platform as well as the model. On Amazon Bedrock, Claude Opus 5 returns that error for a per-message effort change.

Claude Opus 5, Claude Sonnet 5.5 and Claude Haiku 5.5 all support the feature on the Claude API, yet none of them is listed for Amazon Bedrock or for Amazon Bedrock (`bedrock-runtime`). The team can stay on the Claude API, or switch to Claude Opus 5.5 or Claude Fable 5.1, which both Bedrock routes list.